**Which itinovo CRM skill handles which task**

Getting suppliers to confirm services is the job of confirm-with-suppliers, and chasing unanswered quotes belongs to follow-up-open-quotes. Bringing in a client list uses import-clients, loading a supplier's rates uses load-supplier-price-list, recording client emails on a booking uses log-client-emails, and reusing an old offer uses offer-to-template. All six are among the skills shown for itinovo CRM, the Claude marketplace plugin for the travel-industry CRM itinovo.